**Q: One skill is honestly half the job for this hire. I can weight it at 50 in hiring-screener, right?**

A: No, the limit is 40. In the rubric for the hiring-screener skill in Anthropic's Small Business plugin, the should-have criteria (the scored differentiators that produce the ranking) are assigned weights totaling 100, and any single criterion is capped at 40. The reasoning is that above that level the rubric is really a one-question screen and everything else is decoration. With the cap in place, at least 60 of the 100 points always sit with the other should-have criteria.